**`/loop` with a fixed interval in Claude Code**

`/loop` followed by an interval and a prompt creates a fixed-schedule job in your Claude Code session:

```text
/loop 5m check if the deployment finished and tell me what happened
```

Claude handles the request in three steps. It converts the interval, here `5m`, into a cron expression. It schedules the job. Then it confirms the cadence and the job ID back to you.